# Decision guide: how much a Claude API OpenTelemetry destination receives

An OpenTelemetry destination tells the Claude API which OTLP endpoint receives its spans. Three Console settings control the scope and size of what that endpoint gets. They matter because adding a destination makes Anthropic send traces of your organization's Claude Platform activity to a third-party endpoint, where the chosen service holds the delivered data under its own retention and access controls.

**Whose spans?** The **Workspaces** field has three values. Choose **All** to receive spans from every workspace, **Selected** to name the workspaces you want, or **All except** to name the ones to leave out.

**Metadata or content?** **Span content**, in the **Traces** section, is either **Metadata only** or **Full content**.

**How much content per span?** This question arises only with **Full content**. In that mode, **Maximum content size in MB** appears under **Advanced** in the **Traces** section as an optional limit on the content sent in each span.

| Your situation | What to do with the size field |
| --- | --- |
| The value that the Console filled in for your **Provider** fits | Keep it |
| Your observability platform accepts a different amount | Change it to match |
| You want as much as the API allows | Leave it empty |

**What about data retention terms?** OpenTelemetry export is eligible for zero data retention (ZDR), and restrictions apply to Covered Models. A span carries the same ZDR eligibility as the feature that produced it. HIPAA organizations can export metadata. Spans from an SDK take a different route: they travel directly from your environment to your exporter.